Amara manages a small online shop and has pasted product descriptions from several suppliers into one file. She asks Claude Code to tidy the wording, and an error appears saying the content `holds characters that you can't see or type`. On her screen the text looks ordinary, so she cannot tell what to delete.

She does not need to hunt for the characters by hand. For this Claude Code message, the fix is a decision from the user: tell Claude whether to keep those characters or remove them.

Amara believes they are leftovers from copying and pasting, so she replies, "Remove those characters." Someone whose file contains them on purpose would answer, "Keep them." Either response is acceptable, provided it states clearly which of the two outcomes the user wants.